If Claude isn't following a project's instructions after you import the project into Claude Desktop (Claude for Government), the instructions may still be waiting for your approval. From version 1.25927.0 on, the app holds them until you accept them; older versions apply them immediately. Open the project and look for the notice saying that the instructions came from an import. To keep them exactly as they are, click **Use as is**. To change them first, click **Review instructions**, edit, and save.